**curl command to rename an RBAC Group**

*Just need a working curl. Claude Enterprise org.*

Use the Claude API's beta Update RBAC Group endpoint. Set `RBAC_GROUP_ID` to the group's ID and `ANTHROPIC_API_KEY` to your key, then run:

```bash
curl https://api.anthropic.com/v1/organizations/rbac_groups/$RBAC_GROUP_ID \
    -H 'Content-Type: application/json' \
    -H 'anthropic-version: 2026-10-21' \
    -H "Authorization: Bearer $ANTHROPIC_API_KEY" \
    -d '{
          "name": "Engineering"
        }'
```

This sends a `POST` that sets the group's name to "Engineering"; substitute any name of 1 to 255 characters. The request works only for Claude Enterprise organizations. It does not work on groups with source type `"scim"`, which an identity provider provisioned and which cannot be modified via the API.